**Q: Our finance lead has to handle billing in our Claude Console organization, but she shouldn't be creating API keys. Do I have to make her an admin?**

No. Give her the `billing` organization role, which grants the Playground plus billing management and does not include managing API keys. Claude Console organizations have five organization roles, and every one of them includes the Playground:

| Role | What it adds to Playground access |
| --- | --- |
| `user` | Nothing further |
| `claude_code_user` | Claude Code |
| `developer` | Managing API keys |
| `billing` | Managing billing |
| `admin` | Claude Code, API keys and billing, plus managing users |

Reserve `admin` for people who need to manage users. These five names belong to Console organizations; Claude Enterprise organizations use a different set of roles.